`variants` is the required, ordered array in a hillclimb/v2 `state.json` that lists the versions compared in an eval report. The renderer, which turns that file into `report.html`, reads two roles from position. Entry zero is the baseline. The final entry counts as the winner, but only when `summary.best_variant` is absent; a variant id in that field takes precedence.

```json
{
  "variants": [{ "id": "baseline" }, { "id": "v1" }, { "id": "v2" }]
}
```

In this fragment no `summary.best_variant` is set, so `baseline` is the baseline and `v2` is assumed to have won.